A separate workspace and environment for each trust boundary is the suggestion for self-hosted sandboxes, where Anthropic runs the Claude Managed Agents service. The rule changes under self-hosted Claude Managed Agents. There, work at different trust levels is split across whole installations, each made up of one or more servers, their database, and sandboxes. Three trust levels, for example, call for three such installations, and each one is a deployment.